`COOKBOOK_MODEL` is the environment variable that sets the model for every stage of the knowledge-wiki quickstart in anthropics/claude-quickstarts. Five further variables each override a single stage:

- `COOKBOOK_BUILD_MODEL`: the extractors and the resolver
- `COOKBOOK_CONSOLIDATE_MODEL`: the analyzers and the organizer
- `COOKBOOK_QUERY_MODEL`: the analysts
- `COOKBOOK_LEAD_MODEL`: the lead agent
- `COOKBOOK_BASELINE_MODEL`: the raw-documents baseline in the notebook's "What it costs"

By default, the reading agents use `claude-haiku-5-5`, while the lead agent and baseline use `claude-sonnet-5-5`.